**Reloading to recover live data**

A reload is part of two fixes when a colleague in your organization sees a Claude Code dashboard render with no live data. If they refused claude.ai's request for connector access, the refusal holds only until the page loads again, when the permission ask returns. If they never connected the MCP connector the page uses, they first add it at claude.ai/customize/connectors and then reload. Both fixes concern connector-backed artifacts, the web pages that fetch data on viewing, offered on Pro, Max, Ultra, Team, and Enterprise plans from Claude Code v2.1.209.